A bucket's registration has to be deleted and redone when activation is refused after the platform deleted the customer's user profile in Enterprise Frontier Safeguards (EFS) on Claude Platform. The new registration uses the customer's current user profile and a new bucket name. As the final step, the platform passes its customer the new file and commands found under **Finish setup**.